Designing APIs and schemas, migrating legacy code and reviewing large codebases are examples of what Anthropic calls intelligence-sensitive tasks. On long agentic runs, Claude Opus 4.7's highest effort setting, `max`, can produce runaway token usage. Anthropic's April 2026 guidance for Claude Code therefore points to the level just below it, which it says keeps autonomy and intelligence strong while avoiding that problem. This level is `xhigh`, Anthropic's recommended setting for these tasks and for most other coding and agentic uses.